**Save**, **Disable**, **Enable** and **Delete** are the Claude Console controls for managing an existing OpenTelemetry destination, the endpoint to which the Claude API sends spans. They are reached by clicking the destination on the OpenTelemetry settings page while the **Workspace** filter shows **All**. **Save** applies edited settings, and **Delete** is found in the **More actions** menu. After a destination is disabled or deleted, deliveries to it stop within about a minute.